Structured outputs schemas for Claude Mythos Preview and models numbered 5.5 or lower can be designed in two ways against the loss of optional values. The first lists every property in `required` and allows `null` for any value that the input might lack, for instance with `"type": ["string", "null"]`. Its cost is that each nullable property counts toward the per-request limit of 16 parameters with union types. The second keeps some properties optional and lists them after the required ones in the schema.